Two analysts at the same firm hand web research to Claude Cowork in the Claude Desktop app and notice a difference. Priya's tasks open in Google Chrome, while Leon's run in a browser inside the app, although he installed nothing.

Both behaviors are expected. Cowork has a browser built into Claude Desktop that needs no installation. It is rolling out gradually, so it may not have reached everyone yet. Priya already used Claude in Chrome, the extension that lets Claude read, click, and navigate websites, so it stays her preferred browser for Cowork. Leon never used the extension, so Cowork uses the built-in browser for him by default.

The default can be changed. Either analyst can pick between the two browsers in Settings > Cowork > Preferred browser.